**Q: So far my `build.gradle.kts` has just the `anthropic-java` dependency. What else does the Claude API Java quickstart put in that file before `gradle run`?**

Four more blocks, for five in total. `plugins` applies `application`, `repositories` lists `mavenCentral()`, `java` sets the toolchain's language version to 25, and `application` names `QuickStart` as the main class. Together with your `dependencies` block for the Anthropic Java SDK, the file reads:

```kotlin
plugins {
    application
}

repositories {
    mavenCentral()
}

java {
    toolchain {
        languageVersion = JavaLanguageVersion.of(25)
    }
}

dependencies {
    implementation("com.anthropic:anthropic-java:3.27.0")
}

application {
    mainClass = "QuickStart"
}
```

The `mainClass` value matches `QuickStart.java`, saved in `src/main/java/`. A JDK at 25 or later is required. Version 3.27.0 is the quickstart's pin, and Maven Central shows the current SDK version.